**I'm only getting around to running `/matter-close` weeks after the settlement was signed. The resolution date is just today, right?**

Not under the matter-close skill in Anthropic's litigation-legal plugin. It defines the resolution date as the day the matter actually ended, and gives three examples: the settlement being executed, the order being issued, or the dismissal being filed. In your case that means the date the settlement was executed, even though you are recording it later. Today's date does appear elsewhere, in the `last_updated` field of the matter log `_log.yaml`, which the skill sets to today because the close is the last touch on the matter.